A developer who wants a Claude-powered app to be cheaper or faster without losing quality can run the eval loop with quality as a constraint. The headline quality metric does not need to improve, but it must remain within noise of where the baseline put it. That arrangement is how a hillclimb operates when its goal is to cut cost per request or to cut latency.